**Q: I've always pulled text out of slide decks with PyPDF. Why would I involve Claude just to end up with text anyway?**

The two kinds of text differ in quality. According to the Claude Cookbook, using Claude's vision capabilities gives a much higher quality text representation of a slide deck than normal PDF text extraction allows.

Packages like PyPDF can extract text from decks, but slides tend to be heavy on charts and graphs, so extraction is often a poor choice and models struggle to reach the information they need. Claude's PDF support uses both extracted text and vision. If you send the deck as a PDF and ask Claude to narrate each page, describing every visual element and number, the charts can be captured in words too.